Team totals, activity counts for each rep, coaching flags for 1:1 meetings, the plays a team worked and trends are what a manager receives from the Common Room plugin for Claude. Reps are never scored or ranked in this output, according to the plugin's README, and each list it contains can be turned into a segment. The skill that produces it is named `manager-report`.